**Using AWS credentials to attach a file to a session**

An AWS access key ID, secret access key and session token can authenticate the request that puts an uploaded file into a Managed Agents session. In curl, they replace the bearer API key used in the api.anthropic.com example, and a workspace header is added:

```bash
--aws-sigv4 "aws:amz:$AWS_REGION:aws-external-anthropic" \
--user "$AWS_ACCESS_KEY_ID:$AWS_SECRET_ACCESS_KEY" \
-H "x-amz-security-token: $AWS_SESSION_TOKEN" \
-H "anthropic-workspace-id: $ANTHROPIC_AWS_WORKSPACE_ID" \
```

The URL becomes `https://aws-external-anthropic.$AWS_REGION.api.aws/v1/sessions/$SESSION_ID/resources`. The JSON body (`file_id`, `type`, `mount_path`) and the headers `anthropic-version: 2026-10-21` and `anthropic-beta: managed-agents-2026-04-01` stay unchanged. This is how the beta Add Session Resource endpoint is called on Claude Platform on AWS.